**I'm reading through the coding agent example in anthropics/terraform-provider-anthropic. My impression is that its sample skill wants test files kept beside the source code and run through pnpm. Have I got that right?**

Yes. The `backend-conventions` skill, a `SKILL.md` file of house rules for a backend monorepo, states its testing rule this way:

```
- Tests live next to the code as *.test.ts and run with `pnpm test`.
```

That line settles three things for the agent. Test files are placed alongside the code, their names follow the `*.test.ts` pattern, and the command that runs them is `pnpm test`. The skill ships with the `coding-agent` example under `examples/managed-agents`, and its description asks that the rules be applied to every change and review.